`anthropic-ratelimit-tokens-*` headers don't always describe the same limit from one Claude API response to the next. They show values for the most restrictive limit currently in effect. If a workspace's per-minute token limit has been exceeded, for instance, the headers contain that workspace's per-minute token rate limit values. If workspace limits do not apply, they return the total tokens remaining, where the total is input tokens plus output tokens.